A mechanical design engineer wants her CAD system reachable from Claude, and her manager has asked what it will cost and whether an administrator must be involved. Her team works in Onshape, which has a vendor-published MCP. The custom-connector skill in the Claude for Manufacturing plugin gives the setup as two actions: opt in to Onshape Labs, and Subscribe to the FeatureScript MCP Server app. On price, Claude is told to state the cost as not public and unconfirmed, so she gets no figure to pass along. On administration, Claude gives no admin step, because none is documented. Both answers follow from the skill's rule that setup steps are quoted word for word from the "Vendor-published MCP" table in `reference/known-systems.md`, with no paraphrase and no step added.